Ticket Tailor is a plugin listed in the Claude marketplace, at claude.com/marketplace/plugins/ticket-tailor. Its listing sums it up in one line as an "event platform for managing tickets, orders & more." The listing page carries an "Add to Claude" option, which is how the plugin is added to Claude, and it goes on to name the individual tools that the plugin provides.